# Decision guide: what the skill-creator Post-hoc Analyzer suggests

Once the blind comparator in the skill-creator plugin has chosen between two skills, the Post-hoc Analyzer agent unblinds the result by examining the skills and their execution transcripts. It aims to learn what made the winner better and how the loser can be improved. These questions shape its suggestions.

**Which skill is the suggestion for?** Improvement suggestions target the losing skill.

**What kind of change is it?** The analyzer proposes specific instruction changes, tools or scripts to add or modify, examples to include, and edge cases to address.

**What did the winner do well?** The analyzer considers whether the winner had clearer instructions, better scripts or tools, more comprehensive examples that guided edge cases, or better error handling guidance, and it is told to be specific and quote skills and transcripts where relevant. A suggestion can draw on such a strength, as this template entry does:

```json
{
  "priority": "high",
  "category": "tools",
  "suggestion": "Add validate_output.py script similar to winner skill's validation approach",
  "expected_impact": "Would catch formatting errors before final output"
}
```

**How does it rank?** Suggestions are prioritized by impact, with the focus on changes that would have changed the outcome.

**How is it recorded?** Every entry in the `improvement_suggestions` array carries the four fields shown: `priority`, `category`, `suggestion` and `expected_impact`. The template's samples use the priorities "high" and "medium" and the categories "instructions", "tools" and "error_handling".